`Ttl.Ttl1h` and `Ttl.Ttl5m` are the values for a prompt cache lifetime in the Claude API's C# SDK. Either one is assigned to the `Ttl` property of a `CacheControlEphemeral` object, the marker that requests prompt caching. The property is optional, so a `CacheControlEphemeral` may also be constructed without it.

```csharp
new TextBlockParam {
    Text = longSystemPrompt,
    CacheControl = new CacheControlEphemeral { Ttl = Ttl.Ttl5m },
}
```